Claude Opus 4.8 is priced at $5.00 per MTok (million tokens) of input and $25.00 per MTok of output in Anthropic's content moderation estimate, and Claude Opus 5 uses identical rates. With either model, a month of 1 billion 100-character posts works out this way:

- Input: 28,600 MTok × $5.00/MTok = $143,000 USD
- Output: 1,500 MTok × $25.00/MTok = $37,500 USD
- Monthly total: $180,500 USD

Actual costs might differ, because the total is an estimate based on the batch processing prompt.